The `type` field belongs to the `/legal-clinic:deadlines --add` block that the client-intake skill in Anthropic's claude-for-legal legal-clinic plugin produces for each deadline found during intake. It records what kind of deadline is being logged and takes one of eight values: `response`, `hearing`, `statute-of-limitations`, `discovery`, `cure-period`, `filing-window`, `notice` or `other`. The template line reads:

```
type=[response|hearing|statute-of-limitations|discovery|cure-period|filing-window|notice|other]
```